Dmitri's CI logs are cluttered with status messages and chatter from the MCP server under test, and he only wants the answer. Adding `-q` or `--quiet` to the MCP Inspector CLI trims a run down to its result: the payload on stdout, or on failure the error envelope on stderr.

```bash
mcp-inspector --cli node build/index.js --method tools/list --quiet
```

Status lines, advisory warnings and the stderr of a stdio server (one the CLI spawns as a command) are dropped. What Dmitri explicitly asked for stays, namely the `--strict` report and the `--oauth-debug` trace, and so does any OAuth prompt that a human has to answer. When a quiet run fails and the cause isn't obvious, he should run it again without `--quiet`.